REVIEW.md in anthropics/anthropic-cli has rules specific to the hand-written code of the `ant` CLI, under the heading "This repository's own rules". Two of them concern flags and SDK parameters. A new or changed global flag is reported as Important if its tests do not set it both before and after the subcommand. A constant field such as `Type` set on a Go SDK param struct is reported as Important when the SDK's doc comment says the field can be elided, meaning left out.